A hobbyist writing a video app for his chess club converts each frame to color one pixel at a time with `SetPixel`, and the picture lags badly. He wants a quicker way to fill a bitmap.

Pattern 8 of the Video SDK Windows guide in the partner-built Zoom plugin (Anthropic's knowledge-work-plugins repository) uses `LockBits`, which locks bitmap memory for direct access. The guide says it is 100x faster than `SetPixel` and uses it for conversions such as YUV to RGB:

```cpp
Bitmap^ bitmap = gcnew Bitmap(width, height, PixelFormat::Format24bppRgb);
Rectangle rect(0, 0, width, height);
BitmapData^ data = bitmap->LockBits(rect, ImageLockMode::WriteOnly,
                                     PixelFormat::Format24bppRgb);
unsigned char* rgbPtr = (unsigned char*)data->Scan0.ToPointer();
// write pixels through rgbPtr
bitmap->UnlockBits(data);
return bitmap;
```

The bitmap is created as `Format24bppRgb`, locked write-only, filled through the `Scan0` pointer, and unlocked with `UnlockBits` before it is returned.